**Q: We run a nightly summarization job through the Message Batches API. Can we charge that usage to the customers who linked their Claude organizations to our app?**

No. Linked billing, the beta Claude Platform OAuth feature that lets customers pay for Claude usage in your product through their own Claude organization, doesn't cover Message Batches. Every request in a batch has to go out as one that your organization pays for.

There are two ways to mark a batch request as yours. You can set `bill_to` to `self`, or you can leave the `billing_policy` field off the request entirely. With either choice, Anthropic bills the request to you as usual.